Some people want to keep launching each Claude Code session and assigning its task personally, and only need one place to watch several local sessions next to each other. A project wouldn't match that, because in Projects, a public beta on Pro, Max, Ultra, Team, and Enterprise plans, Claude does the starting and tracking. The Claude Code screen built for side-by-side tracking of local sessions you start yourself is agent view.